**Who should hold the `developer` role**

`developer` is a role to grant carefully in self-hosted Claude Managed Agents 0.20.0 if any service of yours trusts session metadata in headers or agent tokens. A person with the role can set that metadata to pose as someone else. Review assignments as part of the upgrade, and keep `developer` only for people you trust.